Tomas, an admin at an insurance company on Claude Enterprise, hears that claude.ai/design is going away. His designers spent weeks getting the company's fonts, colors, and components set up there and ask how to keep that work.

Standalone Claude Design at claude.ai/design is indeed closing for Team and Enterprise plans, and users can migrate their design systems, the brand setups that their projects draw on, to Claude. The admin's part comes first. Before the closure, Tomas opens Organization settings > Artifacts and checks that two settings are on: Artifacts and Design systems. With both on, his designers are able to migrate.

The check matters especially for him because Design systems is off by default on Enterprise plans. If nobody at the company has changed it, he needs to switch it on.